**Removing a user profile from the command line with an API key**

With an API key in `ANTHROPIC_API_KEY` and a `uprof_...` ID in `USER_PROFILE_ID`, one curl command removes a user profile through the Claude API at `api.anthropic.com`:

```bash
curl https://api.anthropic.com/v1/user_profiles/$USER_PROFILE_ID \
    -X DELETE \
    -H 'anthropic-version: 2026-10-21' \
    -H "Authorization: Bearer $ANTHROPIC_API_KEY"
```

The key travels as `Authorization: Bearer`, and the version header carries `2026-10-21`. An application should stop sending the ID first. This command invokes the beta endpoint called Delete User Profile.